**Where to find sample repositories for a Zoom Linux meeting bot**

For working code beyond its own snippets, the Zoom plugin's guide to the Meeting SDK for Linux links two repositories in Zoom's GitHub organization. A developer who wants a bot that joins meetings with no UI and comes with Docker can use the official sample at https://github.com/zoom/meetingsdk-headless-linux-sample. One who needs access to raw audio and video can use https://github.com/zoom/meetingsdk-linux-raw-recording-sample.